# Questions and Answers: Sessions and Credentials in Claude Managed Agents

**Can one session run with a different model or system prompt without editing the agent?**
Yes. At session creation, pass `agent` with `type: "agent_with_overrides"`. Five parts of the configuration can be swapped this way: model, system prompt, tools, MCP servers and skills. The replacement lasts for that single session, and the agent keeps its configuration unchanged.

**My interface shows nothing until the agent finishes a message. Can it display partial text?**
It can, after opting in to event deltas. Include the `event_deltas[]` query parameter on the session stream request, `GET /v1/sessions/{session_id}/events/stream`. Two event types, `event_start` and `event_delta`, then preview the agent's text during generation. The finished message still follows as an `agent.message` event. Since July 22, 2026, the thread-level stream at `GET /v1/sessions/{session_id}/threads/{thread_id}/stream` accepts the same parameter for previewing a subagent's text.

**How does a client step back to an earlier page of sessions?**
Responses from `GET /v1/sessions` include a `prev_page` cursor next to `next_page`. A cursor is a value that identifies a page of results. Supplying the `prev_page` value in the `page` parameter brings back the page before the current one.

**An external API wants its secret in the request body instead of a header. Do vaults handle that?**
Vaults do, for environment variable credentials. The `injection_location` setting on such a credential decides where its value is substituted when the agent's outbound request leaves, at egress. The choices are the request headers, the request body, or both places.